**I assumed the research-agent demo's PDF skill pulls pictures out of a PDF with a pypdf script, since it uses pypdf for merging and watermarks. Is that right?**

No. For extracting images, the `pdf` skill in the research-agent demo of the anthropics/claude-agent-sdk-demos repository uses a command-line program, `pdfimages`, which comes from poppler-utils. A single command does the job:

```bash
pdfimages -j input.pdf output_prefix
```

This extracts all the images in `input.pdf`. The last argument is a prefix for the output names, so the files come out as `output_prefix-000.jpg`, `output_prefix-001.jpg` and so on, with the numbering starting at 000.